A developer at a property-listings site must move its description writer from Claude Opus 4.8 to Claude Fable 5.2. She plans to swap the model name and keep the thinking-depth setting chosen last quarter.

Two more pieces of work are needed. First, she works through the checklist for migrating from Claude Opus 5 to Claude Fable 5.2, with `claude-opus-4-8` as the model ID being replaced by `claude-fable-5-2`. It applies because both Opus models accept `thinking: {type: "disabled"}`, forced tool choice and the `computer_20251124` tool. Where guidance specific to Claude Opus 4.8 differs, that guidance wins.

Second, the setting she wants to keep is `effort`, which controls how deeply the model thinks. A level tuned for Claude Opus 4.8 shouldn't be carried over. She runs a fresh effort sweep, comparing levels on the site's own evals. Claude Fable 5.2 supports all five levels and defaults to `high`.